**Q: What can I actually do with organization invites through the Claude API? I need the list of operations.**

A: The Invites resource in Anthropic's Claude API organization endpoints has four operations:

```
POST   /v1/organizations/invites               Create Invite
GET    /v1/organizations/invites               List Invites
GET    /v1/organizations/invites/{invite_id}   Get Invite
DELETE /v1/organizations/invites/{invite_id}   Delete Invite
```

Two of them use the collection path `/v1/organizations/invites`: Create Invite invites a user to join the organization by email, and List Invites returns the organization's invites. The other two add an `{invite_id}` to the path and act on one invite: Get Invite retrieves it by ID, and Delete Invite deletes it if it is pending.